At a stadium-turnstile vendor, a Java admin backend and a Rust gate-log summarizer share one host and one set of environment variables. Each program needs its own Google project and workspace for its Claude calls, and the developers would rather not write wrapper scripts that swap variables.

Both programs use Claude Models on Google Cloud (Anthropic managed), the Claude API that Anthropic operates through a Google Cloud project. In the Java and Rust clients, both in beta, a builder starts from the environment and accepts overrides, and the explicit values win. The Java chain is:

```java
GoogleCloudBackend.builder().fromEnv()
    .project("turnstile-admin")
    .workspaceId("wrkspc_...")
```

The Rust chain spells the second method with an underscore:

```rust
google_cloud::ClientBuilder::from_env()
    .project("turnstile-logs")
    .workspace_id("wrkspc_...")
```

Each fragment shows only the override calls. The endpoint is still built by the client, and the location stays at its default, `global`.